`view /memories` was the first memory tool command that Claude Sonnet 4.6 issued in the Session 1 run of the Claude Cookbook memory notebook. The memory tool stores Claude's notes as files under `/memories`, and the directory was empty at that point. On turn 2 the model used `create` to write `/memories/review.md`. Its code review of the web scraper arrived on turn 3, after both commands.

```text
🔧 Memory tool: view /memories
✓ Result: Directory: /memories
(empty)

🔧 Memory tool: create /memories/review.md
✓ Result: File created successfully at /memories/review.md
```